To check competitors' campsite availability each morning, an outdoor-gear shop's developer has started assembling a full virtual desktop for Claude. Listing the steps, he sees that each one is a link, a date picker or a results page, and that no other program ever opens.

Claude Platform has a closer fit for that job: the browser use tool. It lets Claude navigate, read and interact with webpages in a browser environment that the developer runs, and it is meant for tasks that stay inside the browser. The computer use tool, which he was preparing for, gives Claude screenshot, mouse and keyboard control of a desktop environment.

The deciding question is whether the task leaves the webpages. The availability check does not, so he should build it on the browser use tool. A later step that types results into a desktop program would call for the computer use tool.